A clinical research coordinator receives a folder that mixes PDFs, Word files and slide decks. She first needs readable text from each file. Then she needs fields pulled from the physicians' notes, with a way to see where each value came from.

Two skills in the Claude for Healthcare plugin (GitHub repository anthropics/healthcare) match these two steps. The doc-extract skill extracts plain text from a document file in PDF, DOCX, XLSX, PPTX, RTF, or plain text/markdown/HTML format. The clinical-note-extract skill extracts structured data from clinical notes "with span-level provenance and null-safety," in the README's words. Span-level provenance, which ties extracted data to a stretch of the note's text, is the part that addresses her wish to trace values. The outputs differ: doc-extract yields plain text, while clinical-note-extract yields structured data.